JSON outputs and strict tool use are the replacements for forced `tool_choice` when code moves from Claude Fable 5 to Claude Fable 5.2. JSON outputs fit when the tool was forced only to obtain schema-valid JSON. Otherwise, use `tool_choice` `auto`, name the tool in the instruction, and put `strict: true` on it. Neither feature is available for Claude Fable 5.2 or Claude Mythos 5.2 in organizations with customer-managed encryption keys. There, keep `auto` and the instruction, omit `strict: true` and `output_config.format`, and validate in application code.